**The agent-development skill**

`agent-development` is a skill, at version 0.1.0, in the plugin-dev toolkit of Anthropic's GitHub repository anthropics/claude-plugins-official. It gives guidance on writing agents for Claude Code plugins, covering agent structure, system prompts, triggering conditions and best practices. Its own description lists the requests that should activate it, among them "create an agent", "write a subagent", "agent frontmatter", "agent tools" and "agent colors".

```yaml
name: agent-development
version: 0.1.0
```